Some responses in a tool loop on Claude Opus 5.5 open with reasoning about the latest result, and others go directly to the next tool call. Both patterns are normal. If the following call is obvious, Claude Opus 5.5 often leaves the thinking out. The feature behind this is interleaved thinking, which allows reasoning between tool calls without requiring it after every result. A developer who wants more reflection can raise effort or add an instruction to the system prompt.